**We prototyped our Zoom meeting feature in Blueprint and plan to move parts of it to C++. I've been assuming both Unreal wrappers for the Zoom Meeting SDK expose the same methods. Is that safe?**

No, that assumption is mistaken. The Zoom plugin for Claude (`partner-built/zoom-plugin` in Anthropic's knowledge-work-plugins repository) has an Unreal lifecycle workflow document that lists this as a wrapper-specific risk: "Method availability differs between C++ wrapper and Blueprint wrapper." A method present in one of the two wrappers may therefore be missing from the other. Before moving logic between Blueprint and C++, confirm that each method you rely on exists in the wrapper you are moving to.